Players in a tabletop role-playing companion app argue over what the game-master agent had noted about a dragon's hoard before last night's session. The developer fetches the note again and sees only today's text.

That is the expected result in a Claude Managed Agents memory store (beta). Retrieving a live memory always returns its newest version. In Python, where `mem` is the memory and `store` is its store:

```python
retrieved = client.beta.memory_stores.memories.retrieve(mem.id, memory_store_id=store.id)
print(retrieved.content)
```

Earlier states live in memory versions, the immutable records created by every mutation. The version endpoints return the retained history: `client.beta.memory_stores.memory_versions.list()` lists versions newest first and can filter by `memory_id`, and `client.beta.memory_stores.memory_versions.retrieve()` returns one with its full `content`. Each version is kept for 30 days, so last night's draft is within reach.